A catering planner asks suppliers for menu prices through Claude. One supplier's answer arrives late, the code sends it along, and the Claude Messages API responds with a 400 error containing ``unexpected `tool_use_id` found in `tool_result` blocks``. The developer can't tell where to look.

This async tools error means that the result isn't a call's first result and no async call in `messages` has its `tool_use_id`. Start by searching the request's `messages` for a `tool_use` block whose `id` equals that value.

In this case the search finds one. The call's first result was therefore final (a result with no `status` always is), so the call was never async and the price list is a second result. Drop it. Claude can get the prices from a later tool call, and future calls should be answered first with `status: "running"` when more results will follow.